On his first day with a tutoring startup, a junior engineer pastes a colleague's TypeScript snippet into an empty project. The snippet talks to Claude through the company's Microsoft Azure account, but its first import points to a package that the project doesn't have yet.

The missing dependency is the Anthropic SDK for Microsoft Foundry, the TypeScript library for calling the Claude API via Microsoft Azure AI Foundry. It comes from npm, and one command adds it:

```bash
npm install @anthropic-ai/foundry-sdk
```

The full package name includes the `@anthropic-ai/` scope, and it differs from `@anthropic-ai/sdk`, which serves the direct Claude API at api.anthropic.com. With the install done, the snippet's import line has a package to load:

```ts
import { AnthropicFoundry } from '@anthropic-ai/foundry-sdk';
```